# Which URL and credentials update a vault? A guide by platform

The Update a Vault call in the Managed Agents beta edits the name and metadata of a vault, a store of credentials for agents. Anthropic's example requests cover three platforms, which differ in address and authentication.

**Calling the Claude API with an API key.** Send the request to `https://api.anthropic.com/v1/vaults/$VAULT_ID` and authenticate with `Authorization: Bearer $ANTHROPIC_API_KEY`.

**Calling Claude Platform on AWS.** The address includes the region: `https://aws-external-anthropic.$AWS_REGION.api.aws/v1/vaults/$VAULT_ID`. The curl request is signed with AWS credentials, using `--aws-sigv4 "aws:amz:$AWS_REGION:aws-external-anthropic"` and `--user "$AWS_ACCESS_KEY_ID:$AWS_SECRET_ACCESS_KEY"`. Two more headers accompany the signature: `x-amz-security-token: $AWS_SESSION_TOKEN` and `anthropic-workspace-id: $ANTHROPIC_AWS_WORKSPACE_ID`.

**Calling Google Cloud (Anthropic managed).** Here the project and the workspace are part of the path:

```
https://claude.googleapis.com/v1/projects/$ANTHROPIC_GOOGLE_CLOUD_PROJECT/locations/global/workspaces/$ANTHROPIC_GOOGLE_CLOUD_WORKSPACE_ID/invoke/v1/vaults/$VAULT_ID
```

The bearer token comes from the gcloud tool: `Authorization: Bearer $(gcloud auth application-default print-access-token)`.

**What stays the same.** All three examples send an identical set of content and version headers and an identical JSON body:

```bash
    -H 'Content-Type: application/json' \
    -H 'anthropic-version: 2026-10-21' \
    -H 'anthropic-beta: managed-agents-2026-04-01' \
    -d '{"display_name": "Example vault", "metadata": {"environment": "production"}}'
```

| Platform | Host | Authentication | Workspace in the example |
|---|---|---|---|
| Claude API | `api.anthropic.com` | Bearer API key | Not sent |
| Claude Platform on AWS | `aws-external-anthropic.$AWS_REGION.api.aws` | SigV4 signing plus session token | Header |
| Google Cloud (Anthropic managed) | `claude.googleapis.com` | Bearer gcloud access token | URL path |